Duplicate callbacks on rejoin are the reason to remove event listeners when a Zoom Video SDK React Native app finishes with a session. Teardown also means leaving or ending that session and releasing the helper and client resources. Separately, compatibility of the SDK version should be checked again ahead of any deployment update. The partner-built Zoom plugin for Claude collects this guidance in its Video SDK React Native 5-Minute Preflight Runbook, under the heading "Confirm Cleanup + Upgrade Posture".